**The second create worked. Is there a stray copy?**

A developer at a bike-rental startup resent a Create a plugin request after the first one ended in a server error. The second request succeeded, and now he wonders whether a twin of his fleet-maintenance plugin is sitting in the marketplace and needs cleaning up.

With the Claude Platform Plugins API, the success itself answers the question. A marketplace normally allows only one plugin per name, so a plugin stored by the first request would normally have made the resend fail with `409 plugin_name_taken`. Since the resend went through, the earlier attempt almost certainly stored nothing.

He can continue his setup using the plugin in the new response. The reasoning is specific to Create a plugin. A resent Create a version can succeed even when the first attempt was stored.